**Protected paths in Claude Code**

Protected paths are a small set of paths that hold repository state and Claude's own configuration, such as `.git` and `.claude`. Every Claude Code permission mode has its own rule for writes to them:

| Mode | Protected-path writes |
| :- | :- |
| `default`, `acceptEdits` | Prompted |
| `auto` | Routed to the classifier model, which decides |
| `dontAsk` | Denied |
| `bypassPermissions` | Allowed |

`plan` mode follows a separate rule that depends on whether bypass permissions are available in an interactive terminal session and whether the classifier reviews commands during planning.